**Fixing under-thinking on hard problems**

Shallow reasoning on a complex problem, such as a hard workload under-thought at `medium`, might tempt a developer to rewrite the prompt. On Claude Sonnet 5 the recommended first step is a higher effort parameter value, either `high` or `xhigh`. A latency-bound application that has to remain at `low` effort can instead include wording like this:

```text
This task involves multistep reasoning. Think carefully through the problem before responding.
```